A developer building a recipe-suggestion app wants to try a few Claude API calls from the terminal before writing any application code. She already has an API key and wants the fewest possible setup steps.

The Anthropic CLI, `ant`, exposes every Claude API resource as a shell subcommand, and it accepts an API key straight from the environment. She exports the key as `ANTHROPIC_API_KEY` and runs a command:

```sh
export ANTHROPIC_API_KEY="your-key-here"
ant models list
```

This route needs no browser step and no stored profile. `ANTHROPIC_API_KEY` sits in the first slot of the order in which `ant` resolves credentials, and the first match wins. If she wants to confirm that the key is the credential in use, `ant auth status` reports which source won.